**I'm a bit nervous about letting an agent loose on my code. I heard Claude Code can show me its approach before it carries anything out. Is that true?**

Yes. The feature is called plan mode. According to Anthropic's "Claude Code: Foundations" webinar, plan mode lets you review the strategy before Claude Code executes it. Suppose you hand Claude Code a bug in your repository: with plan mode, you look over how it intends to tackle the bug first, and execution comes afterward. The webinar teaches plan mode as part of giving Claude Code its first task, along with installing the CLI and running the agentic loop of read, plan, act and observe.